A developer at a publishing house writes a rule that rejects prompts mentioning an embargoed book title. A tester places the title in a project's instructions, chats normally and sees no block.

The rule lives in the AI security server for Inference hooks, a Claude Enterprise feature that sends governed requests out for an allow or deny verdict before the model runs. Governed requests are the inference requests behind a user's conversation or session. What Anthropic sends for them never includes system prompts or tool definitions.

Content that a user supplies outside a message might also go uninspected. Saved preferences, project instructions, project documents and selected code all fall in this group. The tester's result is therefore consistent with the feature's limits. The rule can examine message text, tool calls and results, and text extracted from attachments, but it can't count on seeing those other inputs.